**Command card for key incidents on a self-hosted Claude Managed Agents Compose stack**

**Prepare the terminal before replacing the server API key**

```bash
unset ANTHROPIC_BASE_URL ANTHROPIC_API_KEY ANTHROPIC_AUTH_TOKEN
export COMPOSE_FILE=docker-compose.yml:docker-compose.egress.yml
export COMPOSE_PROJECT_NAME=my-stack
```

Left set, the three `ANTHROPIC_` variables travel through Docker Compose to the server, which would use them for model calls. The second line is for stacks with extra Compose files, and it must name every file, including `docker-compose.yml` and any `docker-compose.override.yml`. The third line applies only when the stack has a custom project name, for which `my-stack` stands in here.

**Preserve evidence before the restart**

```bash
docker compose logs --no-color > incident.log
```

The restart that applies a new server API key wipes the logs, and you need them to look for misuse. Kubernetes operators use `kubectl -n cma-server logs -l anthropic.com/role=server --prefix --tail=-1 > incident.log`. If the old key was the publicly known sample value, someone may have used it: revoke unrecognized environment keys and inspect agents and vault credentials for changes.

**Replace the worker token signing key on a stack that is already upgraded**

This applies when the encryption key was rotated because it might have leaked. Stop running work, stay in the running stack's directory throughout, and run:

```bash
docker compose stop cma-server

echo "DELETE FROM store_config WHERE key = 'worker_token_key';" \
  | docker compose exec -T postgres sh -c 'psql -U "$POSTGRES_USER" -d "$POSTGRES_DB"'
```

Confirm that every server has stopped before the deletion. The SQL is piped into the `postgres` service and removes the `worker_token_key` row from `store_config`. Finish by starting the new release again, which generates a fresh signing key.